**Decision guide: does a request fit the Vylo connection to Claude?**

Vylo, a product that records meetings and writes notes on them, can be connected to Claude through its listing in the Claude marketplace. Two checks show whether a request matches what that listing describes.

**Check 1: Is the request about the user's own conversations?** The stated reason to connect Vylo is so that users can question Claude about conversations they had themselves. The listing mentions what was said, what the user agreed to, and what the user still owes someone. Requests of these kinds include:

- "What was said in my last meeting?"
- "What did I agree to in that conversation?"
- "What do I still owe people?"

**Check 2: Does the request only need Claude to look?** Claude's access to Vylo is read-only. Meetings, summaries and transcripts are all visible to Claude, but Claude can change nothing. A request to correct a line in a stored transcript, or to rewrite a summary inside Vylo, fails this check.

**What Claude has to work with.** Eight tools come with the Vylo listing:

- `list_calls`
- `list_commitments`
- `list_folders`
- `list_people`
- `list_team`
- `get_call_summaries`
- `get_capabilities`
- `get_transcript`

A request that passes both checks fits the connection as the Vylo listing describes it. One that fails the second check asks for something the listing rules out.